When a scene in a Claude-made animation moves too fast or shows an outdated figure, the user can describe the fix in chat and let Claude apply it; "Slow down the second scene" is a typical message. People who prefer to make the adjustment by hand can work in the editor instead. These are the two editing routes in Claude Motion, a beta feature on the Team and Enterprise plans.